Two numbers from the same chart-reading benchmark can look comparable and still come from different setups. Anthropic ran all 100 questions with tools in the standard Claude Managed Agents cloud sandbox and had Claude Sonnet 4.6 grade the answers instead of the reference judge, which rules out a match against the public leaderboard. The results in the Claude Opus 5.5 system card were produced with another grader at `max` effort, so they are also off the table. Small gaps need caution too, as identical configurations varied by as many as 10 points. The benchmark is Surge AI's Chartography.